Claude Tag, the Anthropic product that lets people tag @Claude in Slack channels and delegate work to it, is set up by admins. They do three things: pair Claude Tag with a Slack workspace, grant it access to tools, and set a monthly spend limit. Anthropic described this setup on June 23, 2026, when it announced the beta for Team and Enterprise customers.